**Getting past the first twenty models**

A nightly script that Tomás wrote copies the Claude model catalogue into a spreadsheet, but the sheet never has more than twenty rows. He suspects the rest are being cut off.

Twenty is the default page size of the Claude API's List Models endpoint, `GET /v1/models`. The `limit` query parameter sets items per page; it defaults to `20` and accepts `1` to `1000`. Further pages are reached with cursors, which are object IDs marking a position. `after_id` returns the page immediately after that object, and `before_id` returns the page immediately before it. Both are optional.

```bash
curl "https://api.anthropic.com/v1/models?limit=100&after_id=$LAST_ID" \
    -H 'anthropic-version: 2026-10-21' \
    -H "Authorization: Bearer $ANTHROPIC_API_KEY"
```

Tomás raises `limit` and loops: while `has_more` is true, he sends the response's `last_id` as the next `after_id`. To step backward, he would send `first_id` as `before_id`.